# Error entry: 400 on a `clear_at` system message (Claude API)

**Trigger.** A request using the beta `mid-conversation-system-clear-at-2026-08-21` sets `cache_control` on a `role: "system"` message that has `clear_at: "next_user_message"`.

**Cause.** Such a message is not cache-eligible, so it cannot hold a breakpoint.

**Fix.** Move the marker to the user turn just before it:

```json
{"role": "user", "content": [
  {"type": "text", "text": "Run the next migration.", "cache_control": {"type": "ephemeral"}}
]},
{"role": "system", "content": "List changed files in your reply.", "clear_at": "next_user_message"}
```

**A workaround to avoid.** Dropping `clear_at` and removing the reminder by hand on the following request rewrites history. The prompt cache, which matches an exact prefix, misses from the removal point onward. On Claude Fable 5.1 and 5.2, Claude Mythos 5.1 and 5.2, Claude Opus 5.5 and 5.6, Claude Sonnet 5.5 and 5.6, and Claude Haiku 5.5, each thinking block after that point is invalidated as well. The `clear_at` field exists to prevent this: the reminder shows for one turn and no deletion is required. It runs on the same models and platforms as mid-conversation system messages, which excludes Claude Sonnet 5.

**Correct patterns in a tool loop.**

- With the beta, append a fresh `clear_at` system message after each `tool_result` message.
- Without the beta, add a `text` block after the `tool_result` blocks inside the same user message.

Earlier copies stay in the transcript under both patterns. Claude Sonnet 5.5 can ignore reminders sent after every tool result, so neither pattern should be applied that often on it. Claude Opus 5.6 might ignore a system message that follows tool results unless it names its source, for example by opening with "This app received the following while you were working."